**Is any part of Managed Agents HIPAA eligible?**

*A colleague told me Claude Managed Agents as a whole isn't HIPAA eligible, but that smaller pieces like webhooks might have their own status. Is it decided feature by feature?*

Your colleague has the first half right and the second half wrong. Claude Managed Agents, currently in beta, is not eligible for HIPAA, and that status applies to all Managed Agents sub-features. Webhooks, the notifications sent to your endpoint on major state changes, are one of those sub-features, so they are not eligible either. The endpoints this status applies to are `/v1/agents`, `/v1/sessions` and `/v1/environments`.